The applicant-tracking vendor used by a recruiting agency handed over a client secret and described an OAuth sign-in. The agency's developer wants Claude to pull candidate pipelines from Slack and is trying to fit that secret into the same script that worked for a plain API key.

That script is the wrong route. Credentials added to a Claude Tag Bundle through the Claude Tag API (beta, Claude Enterprise organizations only) are for services that take an API key, a password or a private key. A service that authenticates some other way, an OAuth sign-in or a client secret being the typical cases, is linked by adding a connector to the Bundle in claude.ai.

The word OAuth alone doesn't settle the question. A private key for the OAuth 2.0 JSON Web Token (JWT) bearer flow does have an API credential type, `oauth2_jwt_bearer`.